A developer who has thought of a new starter project for the Claude API, or who sees a way to improve an existing one such as the Customer Support Agent or the Browser Use Demo, can open an issue or submit a pull request. That invitation comes from the README of anthropics/claude-quickstarts, the repository titled Claude Quickstarts, which states: "We welcome contributions to the Claude Quickstarts repository!"